On-demand compaction in the Claude SDK tool runner (beta) compacts when you choose. The helper and its minimum version differ by package:

```
compact_before_next_turn()   Python anthropic 1.7.0 and later
compactBeforeNextTurn()      @anthropic-ai/sdk 0.127.0 and later
```

Both need the beta `compact-2026-09-04`; `compact-2026-01-12` belongs to server-side compaction. Supported models and platforms are named in the Availability section of `https://platform.claude.com/docs/en/build-with-claude/compaction-on-demand`.